**Two back-to-back messages in a remote session transcript have identical timestamps, and another pair looks swapped. Is the Compliance API returning them out of order?**

The order you received is the one to trust. On the Compliance API's remote session messages endpoint, available to Claude Enterprise organizations, each message's `created_at` is a commit timestamp. Consecutive messages can therefore share one value, and a later message can carry a slightly earlier time than the one before it.

Sorting by `created_at` could rearrange those messages, so keep them in the sequence that the `data` array gives you, page after page. If they go into a database, one approach is to save each message's position and order by that. Messages arrive oldest first unless you pass `order=desc`.